Nothing changed in the prompt or the deploy, but every call from a florist's greeting-card message writer to Claude's Messages API comes back with status 400 and this code:

```
cmek_key_disabled
```

The code refers to customer-managed encryption keys (CMEK), where a workspace's data is protected by a key in the customer's key management service (KMS). Messages API requests return this 400 error while the key their workspace uses is disabled. The fix is in the KMS: re-enable the key.

Re-enabling restores access to the protected data, but it doesn't replay anything. Requests that failed while the key was disabled aren't retried, so the developer keeps a list of the orders that hit the error and sends those requests again once the key works. A 503 with `cmek_key_unreachable` is a different case, meaning Anthropic couldn't reach the key.